A ten-second timer decides when the home-brewing assistant hides its "still writing" dots. The developer added it because some live replies from Claude Managed Agents never seemed to end.

Event deltas, the beta feature that previews response text while the model generates it, come with two real end signals. The usual one is the buffered event whose `id` matches the preview: the complete `agent.message` arrives and takes the preview's place. The other is `span.model_request_end`. An error or interruption can keep the buffered event from ever arriving, but `span.model_request_end` still comes, and no more deltas follow for that preview.

In Python, handling both replaces the timer:

```python
for event in stream:
    match event.type:
        case "agent.message":
            previews.pop(event.id, None)  # render the buffered content instead
        case "span.model_request_end":
            previews.clear()  # close anything left unreconciled
```

Here `previews` is the app's own dictionary of in-progress text, keyed by event ID.